When a lookup against an MCP connector fails during a payer's prior authorization review, filling the gap with made-up data is off limits. So is moving on after the current workflow stage, or subskill, produced errors, along with skipping prerequisite checks, overwriting existing files unchecked, and repeating ICD-10 MCP calls for diagnosis codes already queried. These five prohibitions come from the "Common Mistakes to Avoid" list that Claude follows in `prior-auth-review-skill`, the Prior Authorization Review Skill kept in Anthropic's anthropics/healthcare repository on GitHub.